**Retrying a Claude Code feedback report without losing your text**

If a feedback report times out or never reaches the feedback service, your written description isn't lost: Claude Code's feedback dialog holds on to it, and the next step is simply to submit again. Broader trouble, with other requests failing as well, points to checking your network connection. These cases are identified by the words immediately following `Couldn't send feedback`, which are either `(couldn't reach the service)` or `(request timed out)`.